**Reading part types in traced Claude messages**

Image and document data never appears in Anthropic Python SDK OpenTelemetry spans, even with content recording on (`content_mode` of `content`; tracing is beta). A part such as `{"type": "anthropic_image"}` is all that remains of those blocks or of any other unlisted block. The remaining part types trace back to Messages API blocks as follows. A `reasoning` part with `content` was a `thinking` block, minus its `signature`. A `tool_call` part with `id`, `name`, and `arguments` was `tool_use`, `server_tool_use`, or `mcp_tool_use`. A `tool_call_response` part with `id` and `response` was a `tool_result` or a server tool result. A `text` part with `content` was `text`.